**Q: Does the MCP change to -32602 for nonexistent resources alter who can read what, or expose anything new? I'd like to know if there's a security angle.**

SEP-2164, the Model Context Protocol (MCP) proposal created on 2026-01-28 that standardized the resource-not-found error, gives its security implications as "None". What it changes is an error code value: a server reporting a missing resource returns `-32602` (Invalid Params) where the specification previously recommended `-32002`. Access control is untouched by that, and so is data exposure. This assessment belongs to the design as accepted in SEP-2164, which is Final and does not cover protocol changes made afterward.